In regulated verticals, a process that historically took months collapsed into weeks when Claude was accessed through Amazon Bedrock or Google's Agent Platform. The reason given is that most of the enterprise clients concerned had already built their AI procurement, security review, and data-governance frameworks around AWS or GCP, so their supplier inherited those controls. That supplier is JAKALA, the Milan data and AI company, and the claim comes from Marco Di Dio Roccazzella, Global Managing Director of its Data and AI Business Line, in Anthropic's case study.